Prefetching, which means running a Claude API agent's predictable tools up front and putting the results in the first user turn, has side effects that need measuring. The prefetched results add input tokens to the calls that remain. The first call may also think before producing its first output. Time both the typical wait and the slow tail, and check time to first visible output as well if anyone waits on it.